**Why an `unpkg.com` import is blocked in an MCP App**

If an MCP App, the interactive UI an MCP server shows inside a Claude conversation, imports the `App` browser client from `unpkg.com` with no further setup, the import is blocked. The default policy of the sandboxed frame permits inline scripts and scripts from the frame's own origin, and nothing else. The fix is to list `https://unpkg.com` on the UI resource under `_meta.ui.csp.resourceDomains`. A production app should instead bundle the client script into its HTML or host it on its own origin, keeping that origin as the sole `resourceDomains` entry.